A biostatistician reviewing a draft drug trial protocol notices it never says which formats or vocabularies the data will follow. The NIH/FDA Phase 2 and 3 IND/IDE protocol template, which the clinical-trial-protocol skill in Anthropic's anthropics/healthcare repository includes, asks for that list in Section 10.1.9.1. Authors should provide the planned data standards, formats and terminologies, with their versions, used for the collection, tabulation and analysis of study data. The template points to three references: the FDA Guidance for Industry "Providing Regulatory Submissions in Electronic Format — Standardized Study Data", the Study Data Technical Conformance Guide, and the FDA Guidance for Industry "Providing Regulatory Submissions in Electronic Format - Human Pharmaceutical Product Applications and Related Submissions Using the eCTD Specifications".